**Fixing a 401 in a Zoom integration**

A 401 status has two common causes, according to the authorization-patterns reference in the Zoom plugin for Claude, and each has its own remedy. If the request carried no token at all, adding the Authorization header solves it; that case is named `unauthorized`. If a token was sent but has expired or been revoked, the way out is a token refresh or a fresh authentication, and the error for that case is `invalid_token`.